**Using workspace knowledge without contributing to it in Claude Tag**

A team can benefit from notes that Claude Tag (Claude in the team's Slack channels) has saved workspace-wide while keeping its own notes out of that pool. The flow runs one way: the shared workspace memory is readable from the team's channel, and new memories go only into a store that belongs to that channel. The arrangement that gives this behavior is a private Slack channel. Memory for direct messages and for other workspaces is always kept apart as well.